ChatAndBuild, a no-code platform for creating AI applications through natural language, served 140,000 users across 111 countries, according to Anthropic's case study on the company. The case study, titled "ChatAndBuild democratizes AI development globally with Claude," places this count of users and countries among its headline figures.